**Which workspace owns a Claude fallback credit token on Amazon Bedrock?**

*My design has one worker make the first call through bedrock-runtime and a second worker handle retries. I went looking for a workspace setting to line them up.*

No such setting exists there, because Amazon Bedrock has no workspaces. On Bedrock, bedrock-runtime included, a fallback credit token is bound to your caller identity. This is the token that the fallback credit beta can return in `stop_details.fallback_credit_token` when Claude refuses, and that a retry on a fallback model redeems.

For your two workers, the thing to line up is the identity they call with: have the retry go out under the caller identity that received the token. Claude Models on Google Cloud (Google managed) works the same way, with no workspaces and a token bound to caller identity.